Emergency change procedures should be established in advance, according to Anthropic's post "Preparing your security program for AI-accelerated offense." Anthropic says a two-week change-approval cycle for production patches is itself a security risk. It says the same of emergency containment actions, such as taking a service offline, rotating a credential, or blocking a network path. An organization should decide beforehand who can authorize these steps and how fast.